**Where are the actual errors behind "Found N new diagnostic issues"?**

*I'm new to Claude Code. After it edited my Python file, a line said it found some new diagnostic issues, but it didn't list them. How do I see what they were?*

Press **Ctrl+O**. When a code intelligence plugin such as `pyright-lsp` has its language server running and Claude edits a file that server handles, the Claude Code conversation displays only a summary, in this form:

```
Found N new diagnostic issues in M files (ctrl+o to expand)
```

The individual errors and warnings stay hidden until you expand the line with **Ctrl+O**. Claude has already received them from the language server, so the shortcut is for your own reading.